**Predict the outcome: one Python call to the Claude API, four variations**

Here is a Messages API request made with the Anthropic Python SDK. The `inference_geo` keyword argument sits beside `model`, `max_tokens` and `messages`, and chooses where model inference runs.

```python
client = anthropic.Anthropic()

response = client.messages.create(
    model="claude-opus-5-6",
    max_tokens=1024,
    inference_geo="us",
    messages=[
        {"role": "user", "content": "Summarize the key points of this document."}
    ],
)
```

The workspace's `allowed_inference_geos`, its list of permitted geos, contains only `"us"`. Predict each result before reading the answer.

**A. The call as written.** It is accepted, since the model is supported and the geo is allowed. `response.usage.inference_geo` shows where inference ran.

**B. `inference_geo="global"`.** The API returns a 400 error, because `"global"` is not in this workspace's allowed list.

**C. A model earlier than Claude 4.6, with `"us"` kept.** This is also a 400 error, for a different reason: `inference_geo` requires Claude 4.6 or later.

**D. `model="claude-haiku-5-5"`.** The parameter is accepted, as that model is supported.

Cases B and C share a status code, so check both the model and the allowed list when one appears. The supported models are:

| Family | Model IDs |
| --- | --- |
| Opus | claude-opus-4-6, claude-opus-4-7, claude-opus-4-8, claude-opus-5, claude-opus-5-5, claude-opus-5-6 |
| Sonnet | claude-sonnet-4-6, claude-sonnet-5, claude-sonnet-5-5, claude-sonnet-5-6 |
| Haiku | claude-haiku-5-5 |
| Fable | claude-fable-5, claude-fable-5-1, claude-fable-5-2 |
| Mythos | claude-mythos-preview, claude-mythos-5, claude-mythos-5-1, claude-mythos-5-2 |